**Moving a custom Claude Approvals classifier to a lower-cost model**

To make a custom classifier cheaper in Claude Approvals (public beta, Team and Enterprise plans), you can pick a lower-cost model, such as `sonnet` in place of `opus`. The classifier's definition lives in `.claude/classifiers/<name>/def.yml`, and the edit counts once it is on the default branch. The key to change is `model`:

```yaml
# .claude/classifiers/change_risk/def.yml
model: sonnet  # was: opus
```